**Q: Can Claude Code's model picker show the models our gateway offers? And is that mandatory?**

It can, and it is optional. If your LLM gateway, the service that forwards Claude Code's requests to the model provider, serves this endpoint, Claude Code can populate its model picker from the gateway:

```
GET /v1/models
```

The feature is called model discovery. A gateway that doesn't serve the endpoint can still meet the requirements for Claude Code. If you do want discovery, keep redirects away from the gateway's address: model discovery treats any redirect as a failure, so that the credential cannot leak to a redirect target.